An email assistant for a property-management firm sends tenant notices through a tool. Its loop scans each Claude API response for a well-formed tool request and executes any it finds. One day it sent a notice from a response that had been declined.

A complete `tool_use` block (Claude's request to call a tool) doesn't prove that the call should run. A refusal can come after the block is finished, and `stop_reason: "refusal"` then replaces the `stop_reason: "tool_use"` that would otherwise appear. A tool call from a refused response should never be run, so the loop needs to gate on the stop reason:

```python
if message["stop_reason"] == "refusal":
    handle_refusal(message["stop_details"])
elif message["stop_reason"] == "tool_use":
    run_tool_calls(message["content"])
```

The blocks in the refused response, including the tool call, get discarded.